A pull request for a veterinary clinic's appointment assistant adds a small script that lists old encrypted files in an Amazon S3 bucket and removes them weekly. Its author wants to keep the bucket from filling up with what Anthropic writes there.

The script is unnecessary. The assistant runs on Claude Platform with Enterprise Frontier Safeguards (EFS, in beta), and the files are Sealed Safety Data: prompts, responses, and model reasoning encrypted in Anthropic's format. With an S3 bucket on Claude Platform, the customer sets up no cleanup for this data. Anthropic itself deletes each object from the bucket after everything in it has passed the retention period of up to 28 days from the request. The author can close the pull request, with one caveat recorded for the team: old versions and some objects stay longer.